Counting how many users were active one month after their first month takes a conditional distinct count: `COUNT(DISTINCT CASE WHEN a.activity_month = c.cohort_month + INTERVAL '1 month' THEN a.user_id END)`. Similar expressions cover month 0 and month 3, next to a count of the cohort's size. Each user's cohort month comes from `DATE_TRUNC('month', first_activity_date)`, activity by month is brought in through `LEFT JOIN activity a ON c.user_id = a.user_id`, and results are grouped by cohort month. Anthropic's data plugin, in the knowledge-work-plugins GitHub repository, presents this as the cohort retention pattern of its `sql-queries` skill.